**Turn-scoped reminders: server-side and client-side tool loops compared**

A turn-scoped reminder is a system message with `clear_at: "next_user_message"` (Claude Messages API beta, header `mid-conversation-system-clear-at-2026-08-21`). Only a later user message clears it.

- **Server-side tool loop, or continuing after `pause_turn`:** no user message is added, so the reminder goes on rendering.
- **Client-side tool loop:** the application returns `tool_result` blocks in a user message, which clears the reminder. Appending it again after each `tool_result` message keeps it in view.

Claude Sonnet 5.5 might ignore a reminder that follows every tool result, so it should get reminders less often.